**Walkthrough: A Pull Request's Path Through Code Review**

This sequence follows a pull request (PR) through Code Review, the Claude Code feature that uses a team of agents to look for bugs.

**Before the PR exists.** An admin has already enabled Code Review in Claude Code settings, installed the GitHub App and selected this repository for reviews.

**The PR is opened.** The developer takes no extra step and configures nothing. The review starts automatically.

**The review is sized.** A trivial change gets a lightweight pass, while a large or complex one gets more agents and a deeper read.

**The agents work.** They search for bugs in parallel, verify them to filter out false positives, and rank them by severity. Based on Anthropic's testing, an average review takes around 20 minutes.

**Results arrive.** The PR receives one overview comment, along with in-line comments on specific bugs.

**The developer responds.** An internal case that Anthropic described in March 2026 shows this stage. A one-line change to a production service appeared routine and was the sort of diff that usually gets approved quickly. Code Review marked it critical, since it would have broken the service's authentication. The change was corrected before it merged, and the engineer said afterwards that they would not have caught the problem on their own.